**I'm new to Inference hooks. Do they check only what people type, or also the tool calls? The settings response has two "validate" flags and I can't tell how they relate.**

They can cover both. The flags sit in the `inference_hooks_configuration` setting from the Compliance API's `GET /v1/compliance/organizations/{organization_id}/settings`, present only while `inference_hooks_enabled` is true and an endpoint has been saved.

`validate_prompts` reports whether prompts get inspected while `enabled` is true; `enabled` says whether your organization's endpoint is asked for verdicts. `validate_tool_calls` reports whether an inspected request's tool calls must also wait for a verdict before running. The second depends on the first: whenever `validate_prompts` is false, `validate_tool_calls` is false as well.